# How to request the next page of a list in MCP 2026-07-28

Paginated requests in the Model Context Protocol (MCP), version 2026-07-28, share the params type `PaginatedRequestParams`. It has a required `_meta` object and an optional `cursor` string.

1. **Create `_meta`.** Its type is `RequestMetaObject`, which has two required keys and three optional ones. The optional keys are `progressToken`, `"io.modelcontextprotocol/clientInfo"` and the deprecated `"io.modelcontextprotocol/logLevel"`.
2. **Set `"io.modelcontextprotocol/protocolVersion"`.** This required key names the protocol version used for the request. Over the HTTP transport, the value MUST equal the `MCP-Protocol-Version` header, and a server that sees a mismatch MUST answer `400 Bad Request`. A server that does not support the requested version MUST return an `UnsupportedProtocolVersionError`.
3. **Set `"io.modelcontextprotocol/clientCapabilities"`.** This is the second required key. Capabilities are declared with each request instead of once at initialization, and servers MUST NOT infer them from earlier requests. Send them again for every page, even if the request for the first page carried the same value. An empty object says that the client supports no optional capabilities.
4. **Add the `cursor`.** The cursor is an opaque token that represents the current pagination position. When it is provided, the server should return results that start after it.

The finished params look like this:

```json
{
  "_meta": {
    "io.modelcontextprotocol/protocolVersion": "2026-07-28",
    "io.modelcontextprotocol/clientInfo": {
      "name": "ExampleClient",
      "version": "1.0.0"
    },
    "io.modelcontextprotocol/clientCapabilities": {}
  },
  "cursor": "eyJwYWdlIjogMn0="
}
```

Leaving out `cursor` still yields valid `PaginatedRequestParams`. Leaving out `_meta`, or either of its required keys, does not.